**Q: My Outlook on Windows is fully updated through Microsoft 365, so nothing can be out of date. Yet Claude still can't read attachments. What am I missing?**

One component may still be old. Outlook on Windows shows add-ins in the Microsoft Edge WebView2 Runtime, and that runtime updates separately from Outlook and Microsoft 365. At version 137 or earlier, Claude for Outlook may be unable to search, read attachments, or change an open draft.

By default the runtime updates itself, so an outdated copy suggests that your organization may manage its updates. Ask your IT administrator to update it to the latest version, then restart Outlook. Microsoft's guidance on WebView2 and Microsoft 365 Apps is at https://learn.microsoft.com/en-us/deployoffice/webview2-install.